Halfway through a batch of translated files, a backend developer notices that one translation rule is awkward to satisfy. He wonders whether the agent doing the work could simply adjust the rule and carry on. Under Anthropic's Claude Code Migration Kit, it may not. The rulebook, kept at `migration/RULEBOOK.md`, holds the migration's rules, and the kit's `CLAUDE.md` makes it read-only inside any loop. Implementers, reviewers and fixers cite the rulebook, but they never edit it.

The stated reason is short: "The graded party does not relax its own grader." The agents' output is judged against the rulebook, so they cannot be the ones who loosen it. A needed change is queued as an amendment for the human, in this case the developer, and it is applied between batches rather than during one.